**Q: Suppose a release of `claude-agent-sdk` goes out without a wheel for my platform because the file was too large. What would I actually end up with when I install it, and would the CLI still come along?**

You would get the sdist, the source distribution, and it has no bundled CLI. When a wheel of the Claude Agent SDK for Python exceeds PyPI's per-file limit of 250 MiB for this project, the publish job leaves it out, so `pip install claude-agent-sdk` on that platform installs the sdist. The SDK there uses a separately installed Claude Code. You can install Claude Code on its own with:

```bash
curl -fsSL https://claude.ai/install.sh | bash
```